Exploring live events directly from Claude is the stated purpose of the StubHub entry on the Claude marketplace. A user who wants that capability can go to claude.com/marketplace/plugins/stubhub and use the "Add to Claude" button shown there. The tagline on that page, in the listing's own words, reads "Find tickets on the World's Largest Ticket Marketplace".